Which of your services should be able to read a linked customer's credentials? Under Claude Platform Linked billing (beta), only the one that refreshes them. An access token lets its holder bill the customer until it expires, so each customer's access token and refresh token, along with their expiry times, are kept in a secret store that is closed to everything except the refreshing service.